**I found an old scvi-tools script that calls `scvi.data.setup_anndata`. Is that still how you register data, or did it change?**

It changed. The scvi-tools troubleshooting guide in Anthropic's bio-research plugin lists this as a key difference between the 0.x and 1.x APIs. In scvi-tools 0.x, data setup went through a function in the `scvi.data` module. In the 1.x API, which the guide marks as current, `setup_anndata` is called on the model class, `scvi.model.SCVI`.

```python
# 0.x API
scvi.data.setup_anndata(adata, ...)

# 1.x API (current)
scvi.model.SCVI.setup_anndata(adata, ...)
```

Your script is written in the 0.x style. Both forms take the dataset, `adata`, as their first argument; what moved is the place where the function lives, from `scvi.data` to `scvi.model.SCVI`.